**Q: How does tres-tx-story actually draw its picture of a transaction? Does it start laying down SVG straight away?**

The `tres-tx-story` skill in the TRES Finance plugin for Claude Code renders its diagram with the `show_widget` tool (Visualizer), as an HTML widget containing an inline SVG. Drawing does not start immediately, because the skill requires a pre-render checklist to be finished before a single SVG element is written. The checklist has three parts. Part A prepares all the label strings for the arrows. Part B counts the arrows and calculates the SVG height. Part C lays out the Y position of each arrow.